**Is the MCP Registry TXT record missing or at the wrong name?**

A missing MCPv1 record and a misplaced one can be told apart before running `mcp-publisher login dns` against the official Model Context Protocol (MCP) Registry, currently in preview. A proof record that shows up for the `_mcp-auth` selector but not for the domain itself was published under the wrong name. If the domain returns no MCPv1 record, the DNS provider's record name and value need checking, and a correction takes time because of propagation and cached responses. Two `dig` queries give the answer:

```bash
dig TXT example.com +short
dig TXT _mcp-auth.example.com +short
```